**Representing cameras, microphones, speakers and backgrounds on Windows**

A Windows app built on the Zoom Video SDK has a separate class for each kind of device. A camera is an `IZoomVideoSDKCameraDevice`, a microphone is an `IZoomVideoSDKMicDevice`, and a speaker is an `IZoomVideoSDKSpeakerDevice`. Virtual background items appear in the same list as `IVirtualBackgroundItem`. All four names are recorded in the Windows API reference that the partner-built Zoom plugin carries in Anthropic's knowledge-work-plugins repository on GitHub.